**Questions and answers about `design-space-explore` in Claude for Manufacturing**

*What is the skill for?*
`design-space-explore` is a skill in the Claude for Manufacturing plugin that produces variants of a CAD model that already exists. Reading parameters, applying parameter sets, reading properties and creating variant documents make up its work.

*Can it design a new part from a description?*
It never designs from scratch. Building in a new document from a drawing or text specs belongs to step 7 of the `rfq-to-quote` skill.

*Which model does it act on?*
It acts on the design currently open in the Fusion desktop app, through real-time modeling and command-based operations. Fusion's web client does not work, and no server-side fetch path exists for retrieving a document that is not open on the user's machine.

*What happens if that design is not open?*
The plugin's CAD adapter, `cad-adapter.md`, directs Claude to say so and stop. It classes the situation as an unmet precondition and not as a degradation to work around.

*What does the skill need from the CAD tool?*
It needs four operations. One lists the model's dimensions and shows which drive geometry. One regenerates the model against a single set of values. One reads computed properties such as mass, volume and bounding box. The last creates a variant document. The reference files `parametric-check.md` and `variant-generation.md` are both written against this set.

*Does a variant alter the original?*
A variant is a new document or a named configuration, and it is never the base model.